When a turn finishes and the user has to decide what to ask next, a short list of likely follow-ups can appear just above the input box, offering prompts such as "run the tests you just wrote" or "do the same for the settings page". The list holds at most three prompts and is produced after every turn. The plugin that provides it is called next-steps, and its files sit in the GitHub repository anthropics/claude-plugins-community, a read-only mirror of the community plugin marketplace for Claude Cowork and Claude Code.